The search skill in Anthropic's enterprise-search plugin ends with a list of notes, and the first one reads: "Always search multiple sources in parallel — never sequentially". A source here is a connected tool such as chat, email, cloud storage, a project tracker, a CRM or a knowledge base. The note reinforces the skill's fourth step, which has Claude run all sub-queries simultaneously without waiting for one source before searching another.